**Our team plans by OKRs. My understanding is that the roadmap command in Claude's Product Management plugin only does Now/Next/Later. Is that correct?**

No, Now/Next/Later is one of three formats that the listing names. The `/roadmap-update` command in the Product Management plugin, available in the Claude marketplace, supports Now/Next/Later, quarterly themes, and OKR-aligned formats. A team that plans around OKRs (objectives and key results) can use the OKR-aligned format, while a team that groups work by quarter can use quarterly themes. The command serves two jobs, planning a roadmap and reprioritizing it, so `/roadmap-update` applies both when laying out a roadmap and when changing the order of what is on it.